To look up one Managed Agents session on Amazon Bedrock when its identifier is already known, an application places that identifier string at the end of the sessions path and sends a GET request. For the session `sesn_011CZkZAtmR3yMPDzynEDxu7`, the request line reads as follows:

```
GET /anthropic/v1/sessions/sesn_011CZkZAtmR3yMPDzynEDxu7
```

The final segment fills the path parameter named `session_id`. This operation belongs to the beta part of the Claude API and is called Get Session (Amazon Bedrock).